An engineer building an operations dashboard for a video-captioning service wants to store the company's Claude throughput ceilings in database tables and needs to know which fields will arrive. The Rate Limits API supplies them at `/v1/organizations/rate_limits`, which requires Admin API credentials. The response has a `data` array and a `next_page` field. This example is shortened to one entry, and its `next_page` is `null`:

```json
{
  "data": [
    {
      "id": "rlt_01NwFawrTvAijwqn8AjKVBPS",
      "type": "rate_limit",
      "group": {
        "type": "model_group",
        "id": "rlg_01Hq7YkP3mZ9dTwRx4cVbN2s",
        "display_name": "Claude Opus 5.5"
      },
      "models": ["claude-opus-5-5", "claude-opus-5-6"],
      "limits": [
        { "type": "requests_per_minute", "value": 4000 },
        { "type": "input_tokens_per_minute", "value": 10000000 },
        { "type": "output_tokens_per_minute", "value": 800000 }
      ]
    }
  ],
  "next_page": null
}
```

Every entry carries an `id` (prefixed `rlt_` here), `"type": "rate_limit"`, a `group` object identifying the rate limit group, `models`, and `limits` as `{type, value}` pairs. The dashboard can use one row per entry and a child row per pair.